# Review of a team runbook for Claude Code agent view

A team moving to Claude Code v2.1.248 submitted these notes on agent view (`claude agents`, research preview), the screen that lists background sessions running without an attached terminal.

```text
1. Shift+Enter in the dispatch input starts the task and opens it.
2. "has commits that are not pushed anywhere" still blocks deletes after commits land on the default branch.
3. After a long shutdown, old sessions jump to the top as failures.
4. The background service gets 45 seconds to accept connections.
```

**Line 1 is outdated.** Version 2.1.248 turned `Shift+Enter` into a newline key, matching the main prompt. Dispatching and attaching immediately moved to `Ctrl+Enter`, in terminals where the `?` overlay lists `ctrl+enter to start and open`.

**Line 2 needs its conditions.** The same release let a session's deletion go through when its git worktree's commits are already on the local copy of the `origin` remote's default branch and the main checkout has that branch checked out. The refusal quoted in the note was the earlier result in that case.

**Line 3 describes the old display.** Version 2.1.248 marked a session as stopped, with `ended while the background service was off`, if it was not waiting on input and is found dead more than 48 hours after its last activity. `Enter` began asking before it resumed the saved conversation, where a single press used to bring it to the foreground.

**Line 4 has the wrong number.** Version 2.1.246 raised the wait to about two minutes for a newly started service that is alive but slow. The runbook should add that this release retried the start once if the machine slept during it, and quoted the service's first error line when the process died after printing an error.